A small restaurant owner has to decide whether to switch suppliers. Half of what he needs sits in his own emails and documents, and the other half is out on the internet. Checking both by hand takes his evening. Claude's Research feature, announced by Anthropic on April 15, 2025, addresses this split. With Research, Claude can search across a user's internal work context, such as a connected Google Workspace account, and across the web. Anthropic's stated purpose is to help people make decisions and take action faster than before. At launch the feature was in early beta for Max, Team and Enterprise plans in the United States, Japan and Brazil, so the owner would have needed one of those plans.